At an energy consultancy, an agent writes solar-feasibility studies. The developer added a budget helper and now faces two temptations: let the helper write conclusions to save money, or duplicate the expensive agent for every lookup to be safe.

The two-tier research pattern in Claude Managed Agents (beta) does neither. A worker on `claude-haiku-5-5` handles searching, reading and extracting. The lead on `claude-opus-5-6` keeps planning, verification and the final synthesis. The `{"type": "self"}` roster entry, which lets the lead spawn a copy with the same model, system prompt and tools, is reserved for a sub-analysis that needs the lead's full capability, such as a payback model for one large site. The roster lists both, as `"predefined_agents": [worker.id, {"type": "self"}]` in the Python SDK, and the lead's `system` prompt sets the rule: "Keep verification and the final synthesis for yourself; spawn a copy of yourself only for a sub-analysis that needs your full capability."